A data-cleanup script at a library-catalog software company sorts customer records into "good" and "needs redoing." It puts several customers in the second pile because their qualifying flag carries a vague type, even though a colleague set those flags by hand in the Claude Console.

The script is too strict. These flags are Enterprise Frontier Safeguards (EFS) eligibility marks, which a platform offering EFS places on the user profiles of customers it found eligible. A mark made in the Claude Console might appear in `policy_attestations` with the type `unspecified`, and such a mark still counts.

The fix is to treat `unspecified` entries as valid marks. The script should also retrieve each profile with the `platform-efs-attestation-2026-11-05` beta, because `policy_attestations` might be empty without it and the response then can't confirm a mark.